**Q: I had a really good conversation with Claude outside of any project. I figure I need to start over inside the project, since chats stay where they began?**

Chats aren't stuck where they started. To move a standalone Claude chat into a project, click the dropdown arrow next to the chat name and choose "Add to project." A **Move chat** modal appears. Browse or search for the right project there, then click it to move the chat.

That same dropdown menu within the chat handles the other directions too. You can use it to remove a chat from a project, or to move a chat from one project to another if you filed it in the wrong place.